# Two state fields on the intake form, compared

Anthropic's claude-for-manufacturing plugin defines an intake form contract (version 7), the shape into which a request for quote (RFQ) is collapsed. The `customer-inquiry-intake` skill emits the form and the `quote-build` skill consumes it. Two of its fields look alike but measure different things, and the contract warns that confusing them "is how a quiet customer silently becomes a no-bid."

| | `inquiry_state` | `bid_decision_state` |
|---|---|---|
| What it records | Where the inquiry is in its own life | Whether a human has ruled on it |
| Values | `open`, `stale`, `superseded` | `draft`, `confirmed`, `declined` |
| Value during customer silence | `stale` | Still `draft` |

The last row shows why the fields are kept apart. An inquiry that has gone stale waiting on the customer still counts as `open` for decision purposes, and nobody has ruled on it.

No timeout can turn into a decline. The life-cycle field has no `closed` or `declined` value to fall into, and `customer-inquiry-intake` never writes `bid_decision_state: declined`. That value comes only from an estimator.

The separation also holds in the other direction, because a decision is never made stale. Every stale check skips an inquiry whose `bid_decision_state` is `declined`. It has been ruled on, and showing it as waiting on the customer would return decided work to the unbid book.

The third life-cycle value, `superseded`, covers an inquiry replaced by a revision. When a customer revises an RFQ, the header field `supersedes_rfq` links the revision to the earlier RFQ instead of duplicating it. A revised RFQ that creates a second inquiry is, in the contract's account, how a plant comes to quote one job twice against different requirements.